The voice assistant script in the ElevenLabs <> Claude cookbook, `stream_voice_assistant_websocket.py`, can occasionally produce brief pops, clicks or audio dropouts during playback. The cookbook, part of Anthropic's claude-cookbooks repository, traces this to MP3 audio, which is required for the ElevenLabs free tier. When MP3 is streamed in real-time chunks, FFmpeg occasionally receives incomplete frames that cannot be decoded. This typically happens at the start of streaming (the first chunk may be too small), during brief network delays, and at the end of audio generation (the final chunk may be partial).